**Q: I already asked Apple to refund the Claude subscription I bought on my iPhone. That ends the subscription too, so I won't be billed again, correct?**

That's incorrect. A refund request to Apple for a subscription purchased on Claude for iOS leaves the subscription running. Refunding and cancelling are two separate actions, and you need to cancel as well if you want to avoid future charges. The Claude Help Center article "Cancel your Pro, Max, or Ultra subscription" has the cancellation instructions. The refund request itself stays with Apple, which decides at its discretion, and its status is visible at reportaproblem.apple.com.